A 250KB text, such as a long project history, will not fit in a single document of a Claude Managed Agents (beta) memory store, because each document there is limited to 100KB or less. It would have to be split across at least three documents. The API calls these individual text documents memories and places them beneath the store that holds them:

```
/v1/memory_stores/{memory_store_id}/memories
```

The store itself is persistent memory scoped to the workspace.